# Decision guide: which latest-generation Voyage AI text embedding model?

Voyage AI by MongoDB is an embeddings provider that Claude API developers can use. Its latest generation has five text embedding models, which turn text into vectors for comparing meaning. Start from what the project needs most.

**Is retrieval quality the top priority?** Pick `voyage-4-large`. It has the best general-purpose and multilingual retrieval quality.

**Do quality and efficiency both matter?** Pick `voyage-4`. It is also optimized for general-purpose and multilingual retrieval, and it balances the two goals.

**Are latency and cost the main constraints?** Pick `voyage-4-lite`, which is optimized for both.

**Is the content source code?** Pick `voyage-code-4`, which is optimized for code retrieval and agentic coding applications. It succeeds `voyage-code-3`.

**Will you run the model yourself?** Pick `voyage-4-nano`. It is an open-weight model under the Apache 2.0 license, downloaded from Hugging Face. The Atlas Embedding and Reranking API does not serve it.

Context length does not separate these options, since all five accept 32,000 tokens. The embedding dimension, meaning the count of numbers in each vector, differs in one respect:

| Model | Default dimension | Other dimensions |
| --- | --- | --- |
| `voyage-4-large` | 1024 | 256, 512, 2048 |
| `voyage-4` | 1024 | 256, 512, 2048 |
| `voyage-4-lite` | 1024 | 256, 512, 2048 |
| `voyage-code-4` | 1024 | 256, 512, 2048 |
| `voyage-4-nano` | 2048 | 256, 512, 1024 |

All five support the same four sizes, but `voyage-4-nano` alone defaults to 2048.